**Financial Summary (3-Year) in the S&P Global equity research tear sheet**

The Financial Summary is a dense single table in the equity research template of the tear-sheet skill, part of the partner-built S&P Global plugin in the anthropics/financial-services repository. It covers three years in $M, and its columns carry actual fiscal year labels. Nine rows make up the table: Revenue, Revenue Growth %, Gross Margin %, EBITDA, EBITDA Margin %, Net Income, EPS (Diluted), Free Cash Flow and Net Debt.